The SDK Tiering System (SEP-1730) is where Model Context Protocol (MCP) SDKs implement deprecation, according to SEP-2596, the feature lifecycle policy created 2026-04-17. The obligations attach to the deprecation step: Tier 1 SDKs MUST mark the affected API surface as deprecated and SHOULD emit a runtime warning when it is exercised. The later removal of the feature from the specification places no additional requirements on SDK maintainers.